A retry path that resends a Claude Fable 5.2 request to Claude Opus 4.8 will fail with an error if it copies one particular field. That field is `speed`, set to `"fast"`, and it requests fast mode, which Claude Opus 4.8 doesn't offer. Strip it before the retry. On Claude Fable 5.2 itself, fast mode is available in Messages API requests, applies only when opted into, and has its own prices. What to send to use it depends on the platform.